Ms. Okafor's Discernment checklist, named for the 7th grade science teacher featured in Claude Academy's "AI Fluency for K-12 Educators" course, is a set of four questions for reviewing AI-generated material:

1. Is the content accurate for your subject area?
2. Did it land at the right level for your learners, with key vocabulary or concepts introduced and supported?
3. Does it support what students will do with it and where the lesson needs to go?
4. Would anything land badly with your specific students?